SentinelOne's integration with the Claude Compliance API has two parts. Prompt Security scans every prompt and response against the organization's policies and flags violations in real time. Singularity AI SIEM (security information and event management) correlates Claude activity across security telemetry to accelerate investigation, detection, and response. Prompts and responses are available through the Compliance API for Claude Enterprise; for Claude Platform, the API offers activity feed events without conversation content.